`message_delta` is the Claude Messages API stream event for message-level updates. It contains the `stop_reason`, which says why the message ended, and usage information such as `output_tokens`. Incremental content travels in a different event, `content_block_delta`. In raw Server-Sent Events, a `message_delta` looks like this:

```
event: message_delta
data: {"type":"message_delta","delta":{"stop_reason":"end_turn"},"usage":{"output_tokens":12}}
```